**Responding to a leaked Entra token in Claude API federation**

When a Microsoft Entra token used for Workload Identity Federation with the Claude API leaks, disable the Anthropic federation rule that it matches. Two settings shape the exposure beforehand. Matching the rule narrowly on the `oid` claim (the managed identity's object ID) limits the set of identities whose tokens can be exchanged. Accepting longer-lived tokens widens the window in which a leaked one can be traded for an Anthropic access token, and that accepted lifetime is the federation issuer's `max_jwt_lifetime_seconds`.